Five years is the longest lifetime among the credentials of an MCP tunnel in Claude Enterprise, assuming that the tunnel stack's setup component creates the certificates. Swapping this credential for a new one starts with a request to an Owner, who supplies a new setup token for the replacement. The signature on the tunnel's server certificate comes from it, and its name is the certificate authority, or CA.